Breaking down finished courses by department, or congratulating colleagues on a new badge, means combining Claude Academy records with your own data or workflow. Claude Academy is Anthropic's site of courses on using Claude, and the tool for such work is the Admin API's enrollments endpoint, which also supplies completions to a learning management system. Claude Enterprise organizations can call it unless they have HIPAA readiness enabled. Simply seeing the organization's report takes no code at all: that view is **Org reports** in Claude Academy.